Priya's agent enters bookings into an old desktop scheduler. Approving every screenshot wears out her receptionist, who only cares about keystrokes.

The `confirm` option of the Anthropic TypeScript SDK's beta computer toolset (`computer_toolset_20260801`) is asked before each call, so it can approve some calls itself and send the rest to a person:

```ts
import type { BetaComputerConfirmContext } from '@anthropic-ai/sdk/helpers/beta/toolsets';

export async function confirm(ctx: BetaComputerConfirmContext): Promise<boolean> {
  const pressesKeys = 'text' in ctx.input && !!ctx.input.text;
  if (!['type', 'key', 'hold_key'].includes(ctx.member) && !pressesKeys) return true;
  const escape = (ch: string) => `\\u{${ch.codePointAt(0)!.toString(16)}}`;
  return askUser(`Allow ${ctx.member}?\n${JSON.stringify(ctx.input, null, 2).replace(/[^\n -~]/gu, escape)}`);
}
```

`ctx.member` names the tool, and `askUser` is her own prompt. The `pressesKeys` check exists because the `text` of a click, scroll or drag can press any key. `escape` turns each matched character into a `\u{hex}` code point, so invisible characters become readable. This pattern approves plain clicks automatically. If applications on the desktop can send, pay or delete, a person should approve clicks too.